Each week a vineyard management script downloads a JPEG aerial shot of the vine rows. The developer ends up holding raw bytes and needs to get them into a request so Claude can comment on the picture.

The `base64` image source of the Claude Messages API carries the picture inside the request. In Python, one line fetches the file with `httpx2`, encodes it with `base64.standard_b64encode`, and turns the result into a string with `.decode("utf-8")`:

```python
import anthropic
import base64
import httpx2

image_url = "https://example.com/rows.jpg"
image_data = base64.standard_b64encode(httpx2.get(image_url).content).decode("utf-8")

message = anthropic.Anthropic().messages.create(
    model="claude-opus-5-6",
    max_tokens=1024,
    messages=[{
        "role": "user",
        "content": [
            {
                "type": "image",
                "source": {"type": "base64", "media_type": "image/jpeg", "data": image_data},
            },
            {"type": "text", "text": "Describe the vine rows in this photo."},
        ],
    }],
)
print(message)
```

The encoded string goes in `data`, and `media_type` is `"image/jpeg"` for this file. The other supported values are `image/png`, `image/gif` and `image/webp`.